**Q: Any advice from the first-place winner of the Opus 4.7 hackathon for those of us just starting with Claude?**

Bedirhan Keskin, who won the Built with Opus 4.7 Claude Code hackathon with the medical training tool Medkit, advised builders to work with Claude as a thought partner, not just a coding agent. His example came from Medkit's voice engine. Keskin's first instinct was to self-host it, but Claude suggested using a cloud provider in order to move faster. In Anthropic's June 15, 2026 interview he said: "What I value most about Claude is it's not just a code generator, but a thought partner helping me see options I'd otherwise miss."